Your Claude Code chat panel in VS Code may not match the design that first-time installs get by default in desktop VS Code as of v2.1.339. The chat panel is the part of the extension that holds your conversation with Claude. When its appearance differs from that default and you want the default design, the setting to turn on is **New Look**.